**Briefing: the token and the access policy of a Claude Code Discord bot**

Two matters are handled by `/discord:configure`, a skill in the Discord plugin of Anthropic's claude-plugins-official repository: the bot's token, and the policy on who may message Claude through the bot.

*Where the token comes from.* A token is generated in the Discord Developer Portal under Bot → Reset Token, and Discord displays it only once. According to the skill, a token is a long base64-like string, typically opening with `MT` or `Nz`.

*How it is removed.* Running `/discord:configure clear` deletes the `DISCORD_BOT_TOKEN=` line from `~/.claude/channels/discord/.env`. Where that line is all the file contains, the file is deleted.

*Which policy to aim for.* The skill's stated goal for every setup is the `allowlist` policy with a defined list of people. Of the alternative it says: "`pairing` is not a policy to stay on; it's a temporary way to capture Discord snowflakes you don't know." Snowflakes are Discord IDs, and pairing collects them by having a person DM the bot and receive a code for approval. After the IDs are in, pairing has served its purpose and should be switched off. Two instructions to Claude follow from this position: never describe `pairing` as the right long-term choice, and always make the lockdown offer.

*What Discord's own controls contribute.* Discord restricts reach in two ways that the skill names, the requirement to share a server with the bot and the Public Bot toggle. In the skill's view these do not replace a locked allowlist.